**Memory: ordinary treatment under prompt caching**

Memory is one of the Claude API's standard client tools, and it has no special prompt caching interaction. A developer using it follows the same caching rules as for other tool definitions. The cache is a prefix in the order `tools` → `system` → `messages`, a `cache_control` breakpoint on the last tool in the `tools` array caches the definitions up to that point, and modifying tool definitions invalidates all three levels. The text editor and bash tools share this classification with memory.